**Two checking skills compared: accessibility review and approval handoff**

Among the 12 Instagram Posts Agent Skills in Instagram Posts Skills - Automations.app, a plugin found in the Claude marketplace on claude.com, two check posts. Most of the areas that the listing names concern making posts: static feed post briefs, single-image design, carousel storyboards, captions, educational and product posts, offers, social proof and brand voice. The last two areas, accessibility and approval-ready publishing handoffs, match the skills compared here.

| | `instagram-feed-accessibility` | `instagram-feed-approval-handoff` |
|---|---|---|
| Action | Reviews | Validates |
| Subject | Static Instagram images and carousels | An Instagram static-image or carousel posting package |
| Items covered | Visual accessibility, faithful alt text, readable typography, contrast, caption support, mobile cropping | Exact assets, captions, rights, accessibility, claim substantiation, account/format assumptions, human approval |

Alt text is the written description attached to an image, and a carousel is a post of several slides.

The two overlap on accessibility. For `instagram-feed-accessibility` it is the whole job, and the listing breaks it into specific points such as contrast, legible type and mobile cropping. For `instagram-feed-approval-handoff` it is one of seven named items.

Captions appear on both sides as well. The review skill looks at caption support, while the handoff skill counts captions among the contents of the package that it validates.

Rights, claim substantiation, account/format assumptions and human approval appear only in the handoff skill's description. Alt text, typography and cropping are named only in the description of the accessibility skill.